**`client.beta.deployments` (Anthropic Python SDK)**

`client.beta.deployments` manages Managed Agents deployments in the Anthropic Python SDK's beta namespace, using `BetaManagedAgentsDeployment` objects. `create(**params)` sends POST `/v1/deployments`, and `list(**params)` reads the collection. `retrieve(deployment_id)` fetches one deployment, `update(deployment_id, **params)` sends POST `/v1/deployments/{deployment_id}`, and `archive(deployment_id)` sends POST `/v1/deployments/{deployment_id}/archive`. The resource lists no `delete` method.

```python
# client: Anthropic Python SDK client; *_params: request parameters
client.beta.deployments.create(**create_params)
client.beta.deployments.retrieve(deployment_id)
client.beta.deployments.update(deployment_id, **update_params)
client.beta.deployments.list(**list_params)
client.beta.deployments.archive(deployment_id)
```